**Questions and answers on the OpenSTAAD MCP Server listing**

The OpenSTAAD MCP Server is a Claude marketplace plugin through which Claude works with Bentley STAAD.Pro. These answers cover its badge, its terms and its tools.

**What does the "Verified" label on the listing mean?**
"Verified" is a developer tier. Plugins in that tier come from developers whose identity Anthropic has verified. The developer here is Bentley Systems Inc., so the label says that Anthropic has verified Bentley's identity.

**Whose terms apply when someone uses it?**
Bentley's terms apply. The listing states: "Your use of this connector is subject to the Bentley Systems Terms of Use", and it links to that document on www.bentley.com.

**How many tools does the server expose, and what are they called?**
There are five: `discover_api`, `read_skills`, `list_instances`, `execute_code` and `get_status`.

**Does the server help an AI agent learn the API?**
Bentley says that it does, under the heading "AI-friendly". According to the listing, the server provides documentation, guidance and feedback via dedicated tools so that an AI agent can ramp up quickly on the STAAD.Pro API.

**Which statements come from Anthropic and which from Bentley?**
The identity check behind the "Verified" tier is Anthropic's. The "AI-friendly" description and the Terms of Use are Bentley's.